**Q: Service account that creates Claude API user profiles: which credential, which role?**

Use a Developer API key, or a token with the `workspace:developer` scope. Either one has to come from a person or service account holding the developer role or higher. An Admin API key (`sk-ant-admin...`) is the wrong credential for `/v1/user_profiles`, because user profiles, the records that attribute requests to your end customers, are a separate API from the Admin API.

With the Python SDK client set up on such a credential, creation looks like this:

```python
profile = client.user_profiles.create(
    name="Example Corp",
    external_user_details={"reference_id": "cust-123"},
)
```

The TypeScript method is `client.userProfiles.create`.